**Status of the OpenAI SDK compatibility layer**

The OpenAI SDK compatibility layer, which lets official OpenAI SDKs call Claude models, has stable status on the Claude API. Anthropic intends it to stay fully functional and to avoid breaking changes. Even so, the reliability and effectiveness of the native Claude API take priority over the layer. Developers get the best experience from the native Claude API, along with access to the full feature set, which includes PDF processing, citations, thinking and prompt caching.